The lead-with-the-outcome rule sets the order of what Claude Fable 5 writes after finishing a task: result first, supporting detail and reasoning afterward. It is the core of a brevity prompt, which begins:

```text
Lead with the outcome. Your first sentence after finishing should answer "what happened" or "what did you find": the thing the user would ask for if they said "just give me the TLDR." Supporting detail and reasoning come after.
```